**`/System/Volumes/Data/mnt`: tested, but not mandatory**

`/System/Volumes/Data/mnt` is the location that the macOS `/mnt` link points to in the standard setup for Claude Managed Agents memory stores on self-hosted workers (beta). Other locations are allowed, provided the path in the `/etc/synthetic.conf` line is changed to match. It is, however, the sole location Anthropic has tested. The tested configuration was macOS 26.7.1 with the `ant` CLI worker.